**Troubleshooting: Claude Code loses track of claude.ai during `claude mcp add --web`**

*Applies to:* adding a remote MCP (Model Context Protocol) server as a claude.ai connector from the terminal. This requires a claude.ai login and Claude Code v2.1.330 or later (Pro, Max, Ultra) or v2.1.332 or later (Team, Enterprise).

**`Claude Code couldn't reach claude.ai`**
The command has stopped. Run it again, and inspect your network connection if the failure repeats.

**`Claude Code couldn't read your claude.ai connectors`**
The command has stopped. Verify four things: a claude.ai login is active, connectors aren't turned off, `CLAUDE_CODE_SAFE_MODE` isn't set, and your network permits claude.ai.

**`Couldn't check with claude.ai`**
The command is still running and retrying, unless the message begins with `Stopped waiting`. For repeated failures, check the network or sign in again, then rerun the command:

```bash
claude auth login
claude mcp add --web notion https://mcp.notion.com/mcp
```

**`Claude Code can't read your claude.ai connectors, so it won't check again`**
The command is still running, but its checks have ended. Press Enter for another attempt. If that attempt fails, run `claude auth login` and then the command.

**`isn't connected yet`**
Unless it begins with `Stopped waiting`, the command is still running. Complete the steps on claude.ai under the same account and organization that Claude Code is signed in to.

**`Claude Code can't tell yet whether`**
The command is still running. Press Enter after you finish on claude.ai.

**`claude.ai didn't say whether`** or **`Claude Code can't tell if`**
The command has stopped without confirming the connection. Open claude.ai/customize/connectors, confirm that the connector is connected, and run `/reload-plugins`, which also reloads connectors.